MCP tunnels on Claude Platform are a research preview feature, and developers must request access before trying them, using the form at https://claude.com/form/mcp-tunnels. The Claude Platform guidance on hardening, breach response and teardown does not replace the Claude Enterprise procedures. Claude Enterprise has its own separate steps for tracking MCP tunnel expiry dates, responding to a compromised tunnel and removing a tunnel.